A comic-book archive tool uploads scanned issues so Claude can index characters, and its developer sized each batch by counting tokens alone. Batches well under the token budget still turn out too big. Requests to Claude on Amazon Bedrock's `bedrock-runtime` endpoint face two separate ceilings, and the tool tracked only one.

The first is the context window. Claude 4.6 and later models have 1M tokens there, while Claude Opus 4.5, Claude Opus 4.1, Claude Sonnet 4.5 and Claude Haiku 4.5 have 200k tokens. The second is size in bytes: Bedrock limits a request payload to 20 MB. Large documents or many images might hit that cap before the token limit comes close.

The batching code should therefore measure both, starting a new request when the payload nears 20 MB or the tokens near the chosen model's window.